Two developers at a language-learning startup disagree about which Claude model one of their AWS-hosted agent runs was set up with. Jonas, who has the run's ID, decides to look it up.

He calls Get Session (Amazon Bedrock), the beta Claude API endpoint that returns a Managed Agents session for `GET /anthropic/v1/sessions/{session_id}`. The model settings sit inside the session's `agent` object, under `model`. In the sample response they read:

```json
"model": {
  "id": "us.anthropic.claude-sonnet-5-5",
  "effort": {
    "type": "low"
  },
  "inference_geo": "inference_geo",
  "speed": "standard"
}
```

Here `model` is an object with four fields, so the model identifier is at `agent.model.id`. The `effort` field is itself an object with a `type`, while `speed` is the plain string `standard`. These values belong to the sample, and Jonas reads the same paths in his own session's response.